Four Claude 4-generation models are Retired, so requests to them fail on Anthropic-operated platforms such as the Claude API. `claude-sonnet-4-5-20250929` was deprecated on September 30, 2026 and retired on November 30, 2026. `claude-opus-4-1-20250805` was deprecated on June 5, 2026 and retired on August 5, 2026. `claude-opus-4-20250514` and `claude-sonnet-4-20250514` were both deprecated on April 14, 2026 and retired on June 15, 2026.